The eval-audit-and-sweep skill in Anthropic's cwc-workshops repository encodes each dimension of its sweep grid as a visual channel on the plots and uses no text annotation for it. Colour stands for the model, with one colour per family. Line style stands for thinking: solid when off, dashed when on. Marker size stands for effort, with small, medium and large markers for low, medium and high. Its example skeleton, meant to be adapted, sets two of these channels as follows:

```python
LINESTYLE = {"off": "-", "on": "--"}
EFFORT_SIZE = {"low": 7, "medium": 11, "high": 16}
```